Sales staff at a furniture retailer plug in headsets partway through video consultations and want the call to use the headset for both talking and listening. The in-house developer has built the consultation page on the Zoom Video SDK for Web, which changes audio devices with one method for input and another for output.

```javascript
// Switch microphone/speaker
await stream.switchMicrophone(micId);
await stream.switchSpeaker(speakerId);
```

`switchMicrophone(micId)` changes the microphone and `switchSpeaker(speakerId)` changes the speaker, each taking the ID of a device. Since the two are separate calls, the developer makes both to move a salesperson fully onto the headset. They are methods of the media stream, which the app gets from `client.getMediaStream()` once `client.join()` has completed. Like other operations in this SDK, they are async and are called with `await`.